A university lecturer teaching spreadsheet modeling notices that students use text color and background color interchangeably, so neither tells a reader anything. He wants one simple rule to give them.

The 3-statement-model skill in Anthropic's anthropics/financial-services repository separates the two. Font color signals *what* a cell is: an input, a formula or a link. Fill color signals *where* you are: a header, data or a check.

The skill's default palette shows the rule in practice. Blue `#0000FF` text marks an input, black text a formula, and green `#008000` text a cross-tab link. Dark blue `#1F4E79` fill marks a section header, light blue `#D9E1F2` a column header, medium blue `#BDD7EE` a check row or key total, and white or light grey `#F2F2F2` the data area. These colors are defaults that a template's own scheme or the user can override.